# How to Review a Zoom Team Chat Sample Before Building on It

The Team Chat skill of the partner-built Zoom plugin, kept in Anthropic's knowledge-work-plugins repository, offers a sample comparison that names five points for judging Team Chat or chatbot example projects. Work through them for each candidate.

1. Identify the OAuth flow type, and see how the sample handles tokens.
2. Read the approach to webhook signature verification.
3. Find out whether message card rendering is supported.
4. Classify the persistence model, meaning where state is kept, as in-memory, file or database.
5. Note the local development strategy, which the comparison lists as tunnel, mock events or replay fixtures.

Next, weigh the results against what the comparison says about the candidate's shape, or type of sample.

For a minimal webhook bot, steps 2 and 4 line up directly with the comparison's notes. This shape makes signature verification easy to review and is the fastest to set up, which is why it is the recommended pick for quickly validating event flow. At step 4, expect that state usually lives in memory only.

An LLM-enhanced bot, one built around a large language model, raises a concern beyond the five points. The comparison warns that it requires stricter latency and fallback design, so add that to the review. This shape is the one to choose when summarization or assistant behavior is wanted, and it serves as a good reference for how prompts are assembled and how responses are shaped.